Server tool results are cached automatically by Claude's prompt caching, which affects what a response's `usage` shows. When a request uses a server tool such as web search, the `cache_creation` object may report `ephemeral_5m_input_tokens`, the count of tokens written to the 5-minute cache, even though you did not request those writes.